**Zendesk's custom agents: the problem and the product**

Zendesk is a large North American software company that provides AI for customer and employee service. It built a way for its customers to create their own AI agents, called custom agents, for the parts of service work that are specific to each business. These agents run on Claude. According to Anthropic's Zendesk case study, they went from zero to 1 million executions in the first seven weeks of early access.

The agents address the work that happens between a customer's first message and the final outcome. Exceptions to a return policy, complicated warranty claims and detailed billing questions are typical cases. Smaller companies had assigned this work to people, who handled one request at a time. Larger companies with AI teams had built one-off automations, which consumed a lot of engineering time and covered only the easiest cases.

Creating a custom agent has two parts. The customer writes instructions in plain English, then connects the agent to Zendesk actions and to outside tools like Jira and Google Drive in a few clicks. The case study puts this at about 30 minutes for something that used to take months of engineering work.

For customers running custom agents, the case study reports that automated resolution rose by up to 10% and human handle times fell by up to 80%. Both figures are upper bounds.

Shashi Upadhyay, President of Product, Engineering and AI at Zendesk, stated the company's view this way: "The era of generic, one-size-fits-all AI agents is over. The best agents are specialists: deeply grounded in the work, the industry, and the business they serve."